The clean-data-xls skill, part of the financial-analysis vertical plugin in Anthropic's anthropics/financial-services repository, has Claude check spreadsheet data for nine kinds of issue. They are whitespace, casing, number-as-text, dates, duplicates, blanks, mixed types, encoding and errors. This check is the second step of the skill's workflow, called Detect issues.